One automatic resend of the whole history is what an application gets from the Anthropic SDK thread helper when certain continue requests fail. The setting is a message thread (beta) on the Claude Messages API, where later turns normally carry only new messages. The resend, called a replay, draws on the helper's in-memory copy of the conversation and happens a single time. Exactly three errors set it off: `thread_already_continued`, `thread_not_found` and `thread_continue_in_flight`.